According to the `config-guide` skill in Anthropic's claude-tag-troubleshoot plugin for Claude Code, @Claude configuration changes apply to new sessions only. After changing profiles, plugins, repos or instructions, a fresh Slack thread must be started to pick up the change. Existing threads are unaffected, because each one keeps the configuration it was started with for its entire lifetime.